Marisol translates legal contracts on a MacBook and wants to text questions from her iPhone to the Claude Code session she left running at home. She has no interest in registering a bot or managing a token.

The iMessage channel for Claude Code suits her. A channel is an MCP server, installed as a plugin, that pushes events into an open Claude Code session. The iMessage plugin reads the Messages database directly and sends replies through AppleScript, so it requires macOS and needs no bot token or external service. It does require Bun, and her texts arrive only while the session is open.

Channels are in research preview. They need a claude.ai login or a Console API key and are unavailable on Amazon Bedrock, Google Cloud's Agent Platform, and Microsoft Foundry. Team and Enterprise organizations must enable them. She starts at the Claude Code prompt:

```
/plugin install imessage@claude-plugins-official
```